**I have two jobs coming up: working out the cell types in some spatial transcriptomics data, and placing a new dataset onto a reference model someone already trained. Is DestVI the tool for both?**

Only for the first. The decision tree in the scvi-tools skill of Anthropic's bio-research plugin recommends DestVI when you have spatial data and need cell type deconvolution, and the workflow is in `references/spatial_deconvolution.md`. The skill's model guide lists DestVI's input as spatial data plus an scRNA reference. Your second job falls under a different branch. When a pre-trained reference model exists and you want to map a query dataset (your new data) onto it, the tree recommends scArches, described in `references/scarches_mapping.md`.